A Claude Tag Bundle is a named set of access, such as connectors and repositories. It can be attached to Slack channels and workspaces, and also to other things, for example the organization's Slack defaults (organization-wide values set in claude.ai) or a rule that covers many channels. In the beta Claude Tag API, available to Claude Enterprise organizations only, this Python call returns just the channel and workspace attachments, called targets:

```python
client = anthropic.Anthropic()

targets = client.beta.organization.claude_tag.bundles.targets.list(
    "capp_011CZkZjLP1cWxj5EtMmdgbq"
)
```

Any other attachment has to be looked up in claude.ai.